During code review, a teammate flags a loop in a real-estate due-diligence agent. The agent uses server tools through the Claude API. Whenever a retry on another model fails because the API rejected its credit token, the loop simply resubmits everything from the top. The reviewer's comment reads: "Won't this repeat work that already happened?"

She has found a real pitfall. When an application recovers from a rejected fallback credit retry (a retry with a credit token that the API did not accept), the risk is executing server tools a second time. Claude Platform's pattern for this situation is designed around that risk: step down through simpler retries, without running server tools twice. The author can replace the resubmit-everything loop by following Anthropic's example "Recovering from a rejected fallback credit retry".